**Four questions about the `multiagent` block in Claude Managed Agents**

The answers below concern Claude Managed Agents, a beta whose `managed-agents-2026-04-01` header the SDK adds automatically. The examples use the Python SDK. A *lead* (or coordinator) is the agent that delegates work to other agents inside one session.

*How do I stop the lead from using agents that I did not define?* List the permitted agents and disable inline ones in both places. Here `reviewer` and `test_writer` are agents created earlier with `client.beta.agents.create`:

```python
multiagent={"type": "multiagent_20261001",
            "subagents": {"type": "enabled",
                          "predefined_agents": [reviewer.id, test_writer.id, {"type": "self"}],
                          "inline_agents": {"type": "disabled"}},
            "workflows": {"type": "enabled",
                          "predefined_agents": [reviewer.id],
                          "inline_agents": {"type": "disabled"}}}
```

*Must the two lists match?* No. `subagents` and `workflows` each carry their own `predefined_agents` and their own `inline_agents` setting. In the block above, three entries can be spawned as subagents, and only the reviewer is listed for workflow runs.

*What is `{"type": "self"}` doing among the IDs?* It lets the lead spawn a copy of itself. An engineering lead can use a copy to own one independent code change while the specialists handle review and testing. Do not confuse the entry with a name: no agent should be named `self`.

*How does the lead know when to start a workflow run?* A workflow run suits work with many pieces, and the lead's `system` prompt says which tasks call for one. An engineering lead that normally spawns three reviewers can be told: "When the change touches more files than three reviewers can cover, start a workflow run that gives each file to a Concurrency reviewer instead." The reviewer named in that sentence is the agent listed in `workflows.predefined_agents`.